**A worktree holding only part of a monorepo**

Work on an API package may need just that package, the shared package, and the Claude Code configuration folder. A worktree created by Claude can be limited to `packages/api/`, `packages/shared/`, and `.claude/`, along with the files at the repository's root level. That result comes from listing `.claude`, `packages/api`, and `packages/shared` in the `worktree.sparsePaths` setting, for instance in `packages/api/.claude/settings.json`.